# Forum answer: "My streamed tool run died halfway. Can I continue it?"

You can, but only with a new runner and a conversation that you saved yourself. In the Anthropic Python SDK, the streaming tool runner (`client.beta.messages.tool_runner` with `stream=True`) never passes unparseable input to your function. It raises `ValueError` while you read the turn's stream. The used runner cannot be iterated again, and it has no `params` read for recovering the messages.

```python
history = [{"role": "user", "content": task}]

for attempt in range(3):
    runner = client.beta.messages.tool_runner(
        model="claude-opus-5-6",
        max_tokens=64000,
        tools=tools,
        messages=list(history),
        stream=True,
    )
    try:
        for stream in runner:
            for event in stream:
                print(event.type)
            message = stream.get_final_message()
            history.append({"role": "assistant", "content": message.content})
            if message.stop_reason not in ("tool_use", "pause_turn"):
                break
            results = runner.generate_tool_call_response()
            if results is not None:
                history.append(results)
        break
    except ValueError:
        if attempt == 2:
            raise
```

The `try` surrounds the entire `for stream in runner` loop. Inside it, the order is fixed: save the assistant turn, then inspect `stop_reason`, and leave immediately on anything except `tool_use` or `pause_turn`.

People often forget the last three lines of the loop. `generate_tool_call_response()` executes the tools and returns the user turn that holds the matching `tool_result`. A paused turn has no such turn, hence the `None` check. If a continued turn is saved without its results, the Claude API rejects the history when you restart.

The placement rule carries over to hand-written loops that use eager input streaming, meaning tool input sent as it is generated. There too the `ValueError` comes out of the stream iterator, so a guard around only the final-message read misses it.